**`evaluation/run_eval.py` in the content policy enforcement cookbook**

`evaluation/run_eval.py` is the evaluation script of the content policy enforcement cookbook in Anthropic's claude-cookbooks repository. It runs the cookbook's whole pipeline against the labeled samples in all three of its domains: ad creatives, marketplace product listings, and comments and reviews. Launched from the `capabilities/content_moderation/` directory, it performs the full 22-sample evaluation:

```bash
python evaluation/run_eval.py
```